**Which Zoom plugin skill lists "which zoom sdk" as a trigger**

Phrases about orientation and product choice, among them "which zoom sdk", "choose zoom api", "getting started", "zoom integration" and "zoom platform", appear together in one skill's trigger list in the partner-built Zoom plugin from Anthropic's knowledge-work-plugins repository. That list also holds "zoom scopes", "marketplace", "cross-product" and "api vs mcp". The skill that declares them is the cross-product reference `zoom-general`, whose metadata marks it as not user-invocable:

```yaml
name: zoom-general
user-invocable: false
```